**Q: We applied the HIPAA configuration and my team can't use the Code tab in Claude Desktop. Does that mean it's banned?**

It isn't banned, it's off by default. In a Claude Enterprise organization with the HIPAA configuration applied, Claude Code in the Code tab of Claude Desktop stays off until an Owner turns on **Desktop** in **Organization settings > Claude Code**.

The Code tab is covered under your Business Associate Agreement (BAA) with Anthropic. It is one of the three places that count as local mode, meaning a session that runs on a member's own computer, alongside Claude Code in the terminal and Cowork in Claude Desktop. After an Owner enables it, members can use it to process protected health information (PHI), keeping to features inside it that are themselves marked "Covered".